The Zoom plugin in the GitHub repository anthropics/knowledge-work-plugins is a partner-built Claude plugin for planning, building and debugging Zoom integrations. It sits under `partner-built/zoom-plugin`. Among its skills is meeting-sdk, which includes a Windows C++ example at `skills/meeting-sdk/windows/examples/chat.md`. That example shows how an app sends and receives meeting chat messages with the Zoom Meeting SDK.